The assistant-ui × Claude Managed Agents quickstart, in the anthropics/claude-quickstarts repository, treats every session ID sent by the browser as untrusted input. Its setup guide states the rule as "Never trust a conversation ID" and gives two reasons. The ID becomes an API path parameter, and the server's Anthropic credentials can see every session in the workspace. That reach includes sessions belonging to other agents, not only the ones this quickstart's agent is running.